For building accessible user interface (UI) components, the Claude marketplace on claude.com has a plugin that gives Claude tools for browsing a component library's documentation. That plugin is listed under the name React Aria, and the documentation its tools browse is the React Aria documentation. The listing describes its aim in one line, "Build accessible UI components with React Aria."